**I've been wiring up REST APIs for years and figured updating one Zoom Workforce Management organizational group would be a PUT. Correct?**

No, the listed method is PATCH. According to the Workforce Management reference in the Zoom plugin from Anthropic's knowledge-work-plugins repository, a single organizational group is handled at one path with three methods, and PUT is not among them:

```
GET    /workforce-management/organizational-groups/{organizationalGroupId}
PATCH  /workforce-management/organizational-groups/{organizationalGroupId}
DELETE /workforce-management/organizational-groups/{organizationalGroupId}
```

GET retrieves the group and has the operation ID `getOrganizationalGroup`. PATCH updates it, as `updateOrganizationalGroup`. DELETE deletes it, as `deleteOrganizationalGroup`. In each case, `{organizationalGroupId}` is replaced with the ID of the group you are working on.